A finance manager at an engineering consultancy asks staff to log their Claude use in a spreadsheet each Friday, so she can charge it to the right client job. Half the rows are missing, and the codes people type don't match the ledger.

Project tags in Claude Enterprise replace that spreadsheet. Her organization can label projects, chats, and sessions with codes it already uses, such as a work breakdown structure (WBS) code, a charge code, or a client-matter number. She can then see most spend by tag, either in organization settings or through the API, which is in beta.

The place to put the tag depends on where the work happens. Work inside a project uses that project's tags. Work outside a project can be tagged on the chat or session itself. Tags aren't available under some configurations, such as zero data retention or customer-managed encryption keys.